**How to prepare your playbook for a SaaS agreement review**

These steps are for teams using the commercial-legal plugin from Anthropic's claude-for-legal repository. Its saas-msa-review skill measures a subscription agreement against the team's own positions, so the configuration matters.

**1. Know which file is read.** The skill tells Claude to open this file first:

```
~/.claude/plugins/config/claude-for-legal/commercial-legal/CLAUDE.md
```

**2. Configure the side you need.** The playbook has a sales side and a purchasing side. If the side matching the agreement reads `[Not configured]`, Claude is instructed to stop, and the review cannot proceed until you run the cold-start interview for that side:

```
/commercial-legal:cold-start-interview --side <side>
```

**3. Check the general playbook.** Liability, indemnity, termination and governing law apply fully to SaaS deals. Claude runs all the standard checks from the vendor-agreement-review skill, and a SaaS-specific overlay is added for the terms that bite hardest in subscription deals.

**4. Fill in `SaaS positions`.** Claude looks for this section under `## Playbook`, within the matching side. Record the team's stance on six topics:

- auto-renewal notice windows
- acceptable price escalators
- data export rights
- SLA (service-level agreement) thresholds
- subprocessor approval rights
- deprecation notice

**5. Expect no built-in numbers.** The skill ships without defaults for these six topics. Its reasoning is that the right figures change with the size of the deal, the vendor's leverage and how much risk the team tolerates.